Pinning the display to a single kind of modernization is done with the `track` setting; otherwise the way whose files are newest decides. The choices are a reimagine (spec, architecture, services), a rewrite (map, rules, brief, transform) and an uplift on the same stack (delta catalog, baseline, playbook, working copy). Steps, wording and the suggested next command differ for each. This is how the live progress pane in Claude Code's code-modernization plugin adapts to the work underway.